**Q: Priority Tier on Claude Opus 5.6: how do I enable it?**

You can't, because Claude Opus 5.6 doesn't support Priority Tier. This affects organizations that hold a Priority Tier commitment and are migrating from Claude Opus 4.8, 4.7, 4.6, 4.5 or 4.1. If yours is one of them, plan capacity for Claude Opus 5.6 separately from that commitment.

Two facts about limits feed into the plan. On the Claude API, Claude Opus 5.6 shares its rate limits with Claude Opus 5.5, including any custom limits. It also has its own ramp limit, so move heavy traffic over gradually.